**Writing my first Compliance API integration. Can I pass anything from a message's `generated_files` array straight to the file endpoints?**

Yes. The release notes for December 28, 2026, reported that the Claude Compliance API's generated-file download endpoint and its metadata endpoint accept every ID in a chat message's `generated_files` array. That includes IDs that start with `claude_file_`, which a bug had caused these endpoints to reject until December 11, 2026.

You can loop over the array and send each ID to either endpoint. Integrations that already send these IDs to the file endpoints don't need to change anything.